**How do I see which records a HubSpot record is linked to, and how do I add a link?**

HubSpot calls these links associations, and they are handled by the v4 associations endpoints. The HubSpot plugin's API reference in the anthropics/claude-tag-plugins repository documents one call for reading them and one for creating them:

```
GET /crm/v4/objects/{from}/{id}/associations/{to}
PUT /crm/v4/objects/{from}/{fromId}/associations/{to}/{toId}
```

The `GET` lists the associated record IDs along with their association types, and it accepts the `limit` and `after` parameters. The `PUT` associates the two records and takes a body shaped as an array:

```
[{associationCategory, associationTypeId}]
```

That `PUT` is idempotent, so repeating the same request has the same effect as sending it once.